**Q: Is there an `allowed_tools` field on `mcp_toolset`? I'm looking for where to paste my old array.**

The array doesn't get pasted anywhere; it gets translated. `tool_configuration.allowed_tools` belonged to the deprecated `mcp-client-2025-04-04` version of Claude's MCP connector, the beta Messages API feature for remote Model Context Protocol servers. Its replacement is the allowlist pattern on an MCPToolset in `tools`. Set `default_config.enabled` to `false`, then turn each array element into a key in `configs` with `"enabled": true`. An old value of `["example_tool_1", "example_tool_2"]` becomes:

```json
{
  "type": "mcp_toolset",
  "mcp_server_name": "example-mcp",
  "default_config": {"enabled": false},
  "configs": {
    "example_tool_1": {"enabled": true},
    "example_tool_2": {"enabled": true}
  }
}
```

Both halves are part of the pattern: the disabled default and the per-tool entries.